An agent ID like `agent_abc123` is what a Claude Managed Agents session refers to, and it arrives in the `id` field of the response when the agent is created. A small body is enough to get one. This JSON defines a coding assistant on `claude-opus-5-6` with the agent toolset, the `auto` permission policy, and `web_fetch` and `web_search` switched off:

```json
{"name": "Coding Assistant", "model": "claude-opus-5-6", "tools": [{"type": "agent_toolset_20260401", "default_config": {"permission_policy": {"type": "auto"}}, "configs": [{"name": "web_fetch", "enabled": false}, {"name": "web_search", "enabled": false}]}]}
```

The body is sent with the header `anthropic-beta: managed-agents-2026-04-01` to `POST https://api.anthropic.com/v1/agents`.